Before approving any dependency change, Lena, an administrator at a logistics company, asks whether it alters who can read what. A developer has submitted a patch that makes their Model Context Protocol (MCP) server answer requests for missing files with `-32602` instead of `-32002`, and Lena wants to know if permissions are affected.

The patch follows SEP-2164, an MCP proposal created 2026-01-28 that standardized the resource-not-found error code on `-32602` (Invalid Params). Under Security Implications the proposal lists none. Its explanation is that the change affects only error code values; it does not touch access control or data exposure. Lena can review the switch as a matter of compatibility instead. The relevant question is whether connected clients recognize the new number, and SEP-2164 says clients SHOULD treat both `-32602` and `-32002` as resource-not-found during the transition.